**Q: I keep making mistakes when I hand-write and encode the JSON for our plugin marketplace entry. Does Claude Desktop on 3P have a form for this?**

It does, in the in-app configuration window. Go to **Plugins**, click **Add marketplace**, and pick a starting point from four choices: **Blank**, **GitHub repo**, **Git URL**, or **Marketplace URL**. A marketplace is the `marketplace.json` catalog that lists your plugins, and the entry you fill in tells Claude Desktop where it's hosted. The form validates the entry and exports the encoded JSON, so you don't have to encode it by hand.

That validation covers the entry. To check the marketplace itself, click **Validate** in the entry, which is available in Claude Desktop 20.3155.0 or later.